A developer of a spreadsheet assistant runs a test through the company's API gateway, asking Claude to discard stale reasoning. The responses instead say the stale blocks were let through.

The test requests to Claude Fable 5.1 carried the beta header `thinking-binding-controls-2026-08-01` and this setting, which governs `thinking` blocks that fail the preserved-thinking check against the conversation history:

```json
"thinking": {"type": "adaptive", "block_binding": {"prefix_mismatch_behavior": "drop_block"}}
```

A request that sets `prefix_mismatch_behavior` never gets `thinking_mismatch_allowed` entries in `input_transformations`. Seeing one therefore indicates that the field was stripped on the way to the Claude API, and the gateway is the place to look.

The `drop_block_probe.py` replay script applies the same reasoning. Because it always sets the field, it treats such a turn as not evaluated and marks the run inconclusive.